**Ending a Trial Early: Section 10.1.2 of the FDA Clinical Protocol Template**

The clinical-trial-protocol skill in Anthropic's anthropics/healthcare GitHub repository includes an asset named FDA-Clinical-Protocol-Template.md. It is a suggested format for Phase 2 and 3 trials funded by the National Institutes of Health (NIH) and conducted under a Food and Drug Administration (FDA) Investigational New Drug (IND) or Investigational Device Exemption (IDE) application.

Section 10.1.2, Study Discontinuation and Closure, deals with a study that is terminated or temporarily suspended. Its instructions ask authors to list the possible reasons. The suggested ones are a decision by the Principal Investigator (PI), a sponsor or funder decision, regulatory or other oversight bodies, review of serious, unexpected and related adverse events, noncompliance, and futility.

The example text, offered as a guide to be customized, says a study may be suspended or prematurely terminated "if there is sufficient reasonable cause." It names six circumstances and says the list is not exhaustive: unexpected, significant or unacceptable risk to participants; demonstration of efficacy that would warrant stopping; insufficient compliance with protocol requirements; data that are not sufficiently complete and/or evaluable; a determination that the primary endpoint has been met; and a determination of futility.

Two communication duties follow. In the example text, the party that suspends or terminates the study gives written notification documenting the reason, and the author fills in the recipients, such as study participants, the investigator, the funding agency, the IND or IDE sponsor and regulatory authorities. The PI, for any premature termination or temporary suspension, promptly informs study participants, the Institutional Review Board (IRB) and the sponsor and provides the reason(s). For handling enrolled participants after a premature termination, the template refers to Section 7, Study Intervention Discontinuation and Participant Discontinuation/Withdrawal.